An engineer at a ticketing platform is letting GitHub Actions jobs call the Claude API with GitHub-signed tokens. She has started planning a scheduled task to copy GitHub's public signing keys over to Anthropic whenever they change.

That task is unnecessary with Workload Identity Federation (WIF), which exchanges GitHub's identity token for a short-lived Anthropic access token. GitHub makes its OIDC discovery document and its JWKS (the set of public signing keys) publicly available, so the federation issuer that registers GitHub with Anthropic should use discovery mode:

```json
{
  "name": "github-actions",
  "issuer_url": "https://token.actions.githubusercontent.com",
  "jwks": { "type": "discovery" }
}
```

When GitHub rotates its keys, Anthropic refreshes them automatically. She can enter these values in the Claude Console's Connect workload wizard, on the GitHub Actions tile, or send them to the Admin API.